The Verification Portal, Anthropic's site for applying to programs, can accept an application even when the organization cannot use what it requests. A company should therefore review the limits of Enterprise Frontier Safeguards (EFS), which is in beta, before it applies. One limit concerns HIPAA readiness: EFS is unavailable to any organization that has it turned on.